Much of Jonas's week as a game-tools engineer disappears into builds, tests and reviews. He could pick up another task while he waits, but the context switch is tiring enough that he rarely does, and few people choose to.

Parallel sessions in Claude Code change the shape of that week. Jonas runs several Claude sessions at once, each a full Claude Code instance on its own task in its own Git worktree, which is a separate checkout on its own branch. Jobs he repeats become subagents, helpers inside a session with their own context and tool limits. His role moves from working one task at a time to steering, orchestrating and reviewing all the sessions, and eventually to building and monitoring loops. Two or three sessions is a sensible place to begin.